**When `safeguards_storage` can't change to `external`**

`safeguards_storage` is the `inference_data_privacy` sub-field that directs data retained by Anthropic's safeguards systems, and its `external` type points to an External Storage. If an existing Claude API Workspace can't change this field to `external`, create a new Workspace with that storage. The beta Create Workspace endpoint (`POST /v1/organizations/workspaces`) accepts the setting when `efs-2026-10-01` is in the `anthropic-beta` header.

```json
{
  "name": "Replacement workspace",
  "inference_data_privacy": {
    "safeguards_storage": {"type": "external", "external_storage_id": "estrg_..."}
  }
}
```